Before a weekend hackathon, a volunteer organizer has to prepare database clusters for the participants, check on them during the event and pause them afterward. He wants to know whether the MongoDB Atlas plugin for Claude has tools that match those steps. The plugin's marketplace listing names these six cluster tools:

```
atlas-create-cluster
atlas-create-free-cluster
atlas-inspect-cluster
atlas-list-clusters
atlas-pause-resume-cluster
atlas-upgrade-cluster
```

Two of the names concern creation, with `atlas-create-free-cluster` listed separately from `atlas-create-cluster`. Listing and inspecting appear as `atlas-list-clusters` and `atlas-inspect-cluster`, and pausing and resuming share one tool name, `atlas-pause-resume-cluster`. The remaining tool, `atlas-upgrade-cluster`, corresponds to the plugin's stated ability to upgrade clusters.